**I work in drug research, and my impression is that the Elicit plugin on the Claude marketplace is aimed at teams like mine. Correct?**

Yes. The listing describes the Elicit server as "built for life sciences R&D workflows," where R&D means research and development. According to that listing, the server enables agents to survey evidence rapidly, compare findings across studies, and surface key data points without manual literature review. It gives the range of work it accelerates as "everything from target discovery to systematic evidence assessment." The statements about speed and about avoiding manual review are the listing's own claims for Elicit, and life sciences research is the field that it names as the intended use.